**The async stream `Executor`: default and per-stream override**

The `Executor` behind asynchronous streaming in the Anthropic Java SDK is, by default, a cached thread pool dedicated to each client. It lets a Claude API stream proceed without blocking the current thread. An individual stream can leave that pool: create another `java.util.concurrent.Executor` and pass it as the second argument of `subscribe()`, after the chunk lambda. This code sends one stream, built from the `MessageCreateParams` in `params`, to a fixed pool of four threads.

```java
Executor executor = Executors.newFixedThreadPool(4);
client.async().messages().createStreaming(params).subscribe(
    chunk -> IO.println(chunk), executor
);
```